`backend` is an optional argument of `anthropic_beta_bedrock_memory_store` in the Anthropic Terraform provider, and it sets where the memories of an Amazon Bedrock memory store are kept. Leaving it out or setting it to null means `{"type": "managed"}`. Its nested schema requires a `managed` attribute. The value can't be changed after the store is created and cannot be updated in place: configuring a different value makes Terraform replace the resource, destroying it and creating it again.